The developer of a language-tutoring app wrote his own thin HTTP layer for the Claude API. Over several months it collected a loop that repeats failed calls, a parser for replies that arrive piece by piece, a pile of error checks and some logging meant to show where slow requests spend their time. Each piece has its own bugs.

Anthropic's client SDKs include these capabilities already. Each SDK has built-in support for streaming, retries, error handling and OpenTelemetry tracing, which correspond to the four things he built by hand. Each also provides type safety and interfaces idiomatic to its language. This holds across the client SDKs for Python, TypeScript, C#, Go, Java, PHP, Ruby and Rust (the Rust SDK is in beta). He can adopt the SDK for his app's language and retire the homemade layer.